Ngozi left her laptop on a train. It was signed in to the GitHub command-line tool, and she had shared that same sign-in with Claude for remote coding work. She wants the credential dead everywhere.

The token sent by `/web-setup` in the Claude Code CLI is invalidated on GitHub's side. Disconnecting GitHub from her Claude account would leave it valid. Since she signed in to `gh` through the browser, the token belongs to the **GitHub CLI** entry on GitHub under **Settings > Applications > Authorized OAuth Apps**, and she revokes that entry.

Revoking it signs the GitHub CLI out on her machines, and her Claude Code cloud sessions lose GitHub access. On her replacement laptop she restores both by running `gh auth login` in the shell and `/web-setup` in the Claude Code CLI again.